A model's answer can name the right project risk in words that differ from yours, and it shouldn't be marked down for that alone. Claude Academy's example eval for Meridian, a fictional engineering consultancy, avoids this by having its LLM judge (a second model that grades answers) work from the report rather than from your phrasing. You still need something to check against when you hand-grade a sample, so the answer you wrote in advance stays on file. That record, withheld from the judge's prompt but kept, is the expected answer.